A media company moved its scheduled jobs to a new cloud host. The job that labels Claude projects by publication ran fine from the office network, and from the new host it receives `403` with the same Admin API key.

That job sets project tags using the Claude Admin API, in beta with the header `ce-project-tags-2026-10-09`. The response body settles the cause: `error.details.error_code` is `ip_not_in_allowed_range`. The request came from outside the organization's IP allowlist, the set of addresses from which requests are allowed. The remedy is to send it from an allowed address, so the developer routes the job through a machine on the allowlist.

A `403` with no error code has a different cause, namely an Admin API key that lacks the scope the request needs.